# Where the role lives: C#, Go and Java compared

Every message sent to Claude's Messages API is a user, assistant or system message. Older SDKs recorded that choice in a role field. The C# SDK v13, Go SDK v2 and Java SDK v3, which send API version `2026-10-21`, make `MessageParam` a union with one type per role, so the type you build decides the role.

**Writing a role**

| SDK | Build a message |
| --- | --- |
| C# v13 | `new UserMessageParam { Content = "Hello, Claude" }` or `new UserMessageParam("Hello, Claude")` |
| Go v2 | `anthropic.MessageParam{OfAssistant: &anthropic.AssistantMessageParam{Content: blocks}}` |
| Java v3 | `MessageParam.ofUser("Hello, Claude")`, `ofAssistant` or `ofSystem` |

A C# role class converts to the union implicitly. The Go literal omits `Role`, since each type marshals its own. Java has lost `MessageParam.builder()` and `toBuilder()`.

**Reading a role**

C# still exposes `Role` on the union, but the `Role` enums in `Anthropic.Models.Messages` and `Anthropic.Models.Beta.Messages` were removed. The value is now a `MessageParamRole`, or a `BetaMessageParamRole` in beta:

```csharp
if (message.Role.Value() == MessageParamRole.Assistant) { }
```

Go removed names that look almost the same: the `MessageParamRole` and `BetaMessageParamRole` types and their constants. Test which pointer is set instead. `OfUser` holds a `*UserMessageParam`, `OfAssistant` an `*AssistantMessageParam`, and `OfSystem` a `*SystemMessageParam`. For the role as text, `message.GetRole()` returns a pointer to a `string`, which is `nil` when no field is set.

```go
if message.OfUser != nil {
	blocks = message.OfUser.Content
}
```

Java keeps `role()` as it was. The underscore methods `_role()`, `_content()` and `_additionalProperties()` moved to the per-role classes, which you reach through `asUser()`, `asAssistant()` or `asSystem()`.